# Troubleshooting plugin marketplace listings and defaults

These entries cover the marketplace endpoints of the Plugins API, which serves Claude Enterprise organizations through an Enterprise Admin API key. Claude Console organizations and organizations with HIPAA readiness enabled cannot call it. A marketplace holds plugins, and its `default_installation_preference` is the organization-wide installation value for plugins that have no setting of their own.

**"The library marketplace is missing from the list."** It is listed only once something has first been created in it, whether in claude.ai or through the API. Otherwise, `GET /v1/organizations/plugin_marketplaces` supplies a marketplace's ID before it holds any plugin, and that ID is what you use to upload or to filter the plugin list.

**"Personal marketplaces clutter my results."** The list includes both organization and personal marketplaces, sorted by `created_at` descending. Pass `owner_type` as `organization` or `user`, or filter by `source`. The call needs `read:plugins`, and `limit` ranges from 1 to 1,000.

**"Do I have to page by hand in Python?"** Iterating over `client.organization.plugin_marketplaces.list(owner_type="organization")` fetches more pages as needed. When the ID is already known, `client.organization.plugin_marketplaces.retrieve("marketplace_01Lp8uM5qS1yG6tV3aW4kQ7r")` returns that one marketplace from `GET /v1/organizations/plugin_marketplaces/{marketplace_id}`, with the same `read:plugins` scope.

**"I wrote `not_available` over `not_available`, and it registered as a change."** The marketplace had never been given a default. In that state it reports `not_available` with no stored setting, so any first write counts. Later writes of the value already set do nothing.

**"I want to clear the default."** A default cannot be reset to `null`. You can change it to a different value.

**"The default changed, but my plugins look untouched."** Changing the default leaves every plugin's `updated_at` unaltered and emits no per-plugin events. Look for the one `marketplace_updated` event instead.